**Q: `notifications/events/terminated` vs `notifications/events/error` in MCP: they look the same to me. Difference?**

The shape is identical and the meaning differs. In the MCP Events extension (SEP-3415, created 2026-10-05), `notifications/events/terminated` is how a server ends a subscription in push mode, the long-lived `events/stream` request. Its shape is:

```
{error: {code: integer, message: string, data?: object}, _meta: {"io.modelcontextprotocol/subscriptionId": string | integer}}
```

`notifications/events/error` uses that same shape but indicates that a single event failed. `notifications/events/terminated` indicates that the subscription has ended. Because the payloads match, branch on the method name. On `notifications/events/terminated`, the client SDK SHOULD remove the subscription and notify the application.